**Decision guide: putting a Claude Code subagent definition to wider use**

A subagent definition is a Markdown file with YAML frontmatter. Three routes carry it beyond one person's or one project's folder.

**You administer an organization and want everyone on one definition.** Deploy a managed subagent. Place the markdown file in `.claude/agents/` inside the managed settings directory, with the same frontmatter format that project and user subagents use. If a developer has a project or user subagent with the same name, the managed definition wins.

**You want people to get the subagent by installing something.** Ship it in a plugin. Once the plugin is installed, its subagents load automatically alongside the user's custom subagents, and the @-mention typeahead lists them under their scoped name. Plan around one limit as the author: `hooks` and `mcpServers` in a plugin subagent's frontmatter are ignored, and so is `permissionMode`. Put hooks in the plugin's `hooks/hooks.json` and MCP servers in its `.mcp.json`. Both are then in force whenever the plugin is enabled, which is broader than applying only inside the subagent.

**You want the same role as a member of an agent team.** Reuse the existing definition for a teammate. Name the subagent type when you ask Claude to spawn the teammate, and Claude Code applies parts of that definition to it. The teammate is not guaranteed the whole definition, since the scopes and the parts that apply depend on the display mode.